New project codes at a civil engineering firm are born in its ERP system. One of them can't be put on a claude.ai project, because the category accepts only codes from a fixed list and this code is missing.

That category is a tag key in Claude Enterprise project tags, with `allow_any_value` set to `false`. The Admin API, in beta for eligible organizations, can extend the list. The call is addressed by the tag key's ID, which starts with `tkey_`, not by its name:

```python
import anthropic

client = anthropic.Anthropic()

tag_value = client.beta.organization.apps.project_tag_keys.values.create(
    "tkey_011CApj74oBi3YEPAowfXi4W",
    value="CC-4410",
)
print(tag_value.value)
```

The ID comes from `client.beta.organization.apps.project_tag_keys.list()` in the same Python SDK. With the value listed, the project can take it. Everyone in the organization can see tag key names and values, so sensitive information must be kept out of both.